`allowed_callers` is a tool definition property in the Claude API that restricts which callers can invoke a tool. It belongs to programmatic tool calling, in which code running in the code execution sandbox calls tools. Neither `mcp_toolset` nor the wait tool supports it. The client toolsets `computer_toolset_20260801` and `browser_toolset_20260801` take the property but allow just one value, `["direct"]`, so they can't list a code execution caller:

```json
{
  "type": "browser_toolset_20260801",
  "allowed_callers": ["direct"]
}
```